**Memo to a team lead: freelancers are joining your project channel**

Two freelance designers will join #rebrand as Slack guests on Monday, and you asked for Claude to stay useful there. These are the choices in the Claude Tag API, a beta for Claude Enterprise organizations only.

*While a guest is present.* The `guest_policy` setting then applies to everyone in the channel, employees included.

- `{"type": "restrict"}` (**Restrict** in claude.ai): Claude answers nobody.
- `{"type": "allow"}` (**Full access**): Claude answers.
- `{"type": "channel_only"}` (**Channel only**): Claude answers with only the Bundles attached to the channel itself. The request returns `400` if our organization doesn't have this option.

If #rebrand is ever shared through Slack Connect or across an Enterprise Grid, the guest restrictions can apply with no guest present at all.

*During slow weeks.* The project has long gaps. Under the `automatic` reply mode (**Respond automatically**), Claude reads along and replies when it can help, but it can stop reading a quiet or busy channel on its own. The `always_awake` mode (**Always awake**) behaves the same way except that Claude doesn't stop by itself. That mode might not be available in a given channel.

I propose these `settings` for Update Slack Channel:

```json
{
  "settings": {
    "guest_policy": {"type": "channel_only"},
    "reply_mode": {"type": "always_awake"}
  }
}
```

*Timing.* Please pick a moment when nobody has work in progress with Claude. A guest policy change on a channel can end its running sessions, even when made through Set Up Slack Channel, and they end in the background without the response waiting. A workspace-level change ends nothing right away, though a session in an inheriting channel can end at its next message.